# Code review: moving a tunnels script off the deprecated Admin API

A pull request updates the shell variables of a script that manages MCP tunnels on Claude Platform (research preview):

```diff
- TUNNELS_PATH="/v1/organizations/tunnels"
+ TUNNELS_PATH="/v1/tunnels"
  BETA="mcp-tunnels-2026-05-19"
  SCOPE="org:manage_tunnels"
```

**Comment 1: the migration is one-third done.** The old Admin API surface combined the path `/v1/organizations/tunnels`, the beta header `mcp-tunnels-2026-05-19` and the scope `org:manage_tunnels`. It is deprecated, although it continues to work during a migration window. Moving off it takes three changes, and this diff makes only the first. The finished version is:

```bash
TUNNELS_PATH="/v1/tunnels"
BETA="mcp-tunnels-2026-06-22"
SCOPE="workspace:manage_tunnels"
```

**Comment 2: the scope must be on the token.** Editing the variable is not enough unless the token itself changes. The access token has to come from Workload Identity Federation (WIF) and hold `workspace:manage_tunnels`. Please do not add a fallback to an Admin API key, since MCP tunnels endpoints refuse those keys.

**Comment 3: verify the full header set.** Each request needs `Authorization` with the WIF-exchanged bearer token, `anthropic-version` and `anthropic-beta`. For the call that uploads a CA certificate, the request line and required headers should read as follows (body omitted):

```http
POST /v1/tunnels/{tunnel_id}/certificates
Authorization: Bearer <token>
anthropic-version: 2026-10-21
anthropic-beta: mcp-tunnels-2026-06-22
```

**Comment 4: respect the certificate limit.** A tunnel holds at most two active CA certificates at once. That allowance is what makes zero-downtime rotation possible, so any upload logic in the script should plan for an old and a new CA together, and never for a third active one.